**`messages.create` in the Claude support chatbot**

`self.anthropic.messages.create` is the Anthropic Python SDK call that Anthropic's example customer support chatbot uses to reach the Claude API. It passes the model, the system prompt `IDENTITY`, a token limit, the conversation history and the tool definitions in `TOOLS`. `MODEL` is `"claude-opus-5-6"`, and callers set `max_tokens` to 2048. `IDENTITY`, `TOOLS`, `MODEL` and the `get_quote` function come from `config.py`.

```python
from config import IDENTITY, TOOLS, MODEL, get_quote

response = self.anthropic.messages.create(
    model=MODEL,
    system=IDENTITY,
    max_tokens=max_tokens,
    messages=messages,
    tools=TOOLS,
)
```